A paraplanner is assembling a packet on the first half of the year for a business owner. She wants to be sure that any report in it matches those months, and that a mismatch would be easy to spot.

Anthropic's Claude for Financial Advisors plugin addresses this in `partials/rules/report-only-systems.md`, its rules for portfolio systems that run reports but return no structured holdings. Before running a report, Claude is told to set the start and end to the period the work covers. It is never to pass through a date range that arrived already filled in, because such a default produces a report for some other window while the call still succeeds. Claude is also told to state the period the report covers wherever the report appears, "so a wrong range is visible rather than silent."